**`age_verified` (retired activity type)**

`age_verified` is a retired activity type in the Claude API's Compliance API. It recorded that a user's age was verified. The feed at `GET /v1/compliance/activities` no longer records age verifications, so no new activities of this type are added. Activities of this type that were recorded earlier are still returned.

```
GET /v1/compliance/activities?activity_types[]=age_verified
```